Farida runs build infrastructure at an insurance software firm. She is starting Claude Code's self-hosted runner on a Windows server without naming a folder for checkouts. Meanwhile, developers behind her gateway report that streams to Bedrock disconnect while Claude thinks for a long time.

Claude Code 2.1.229 touched both issues. It changed self-hosted runner startup on Windows to require an explicit `--base-dir`, because there is no default checkout directory on Windows. Farida has to pass that flag with a directory of her choosing.

For the disconnects, the release added SSE keepalive pings to gateway streaming responses during long thinking pauses. Their purpose is to prevent idle-timeout disconnects on Vertex and Bedrock upstreams, which is the failure her developers describe on Bedrock.